**Telling built-in roles from custom roles**

To sort a Claude Enterprise organization's roles into built-in and custom groups, test for each value explicitly. Assuming that anything other than `built_in` must be `custom` is unsafe, because additional values may be introduced. The value to check is `type` inside the role's `source` object, as returned by `GET /v1/organizations/rbac_roles`. That beta Claude API endpoint, List RBAC Roles, is offered only to Claude Enterprise organizations. A custom role carries:

```json
{
  "source": {
    "type": "custom"
  }
}
```